# Worked example: a recording bot with the Zoom Meeting SDK for Linux

A developer wants a headless bot that stores the audio and video of a Zoom meeting. The Zoom plugin's `meeting-sdk/linux` skill (partner-built, in Anthropic's knowledge-work-plugins repository) gives the pipeline: join, call `StartRawRecording`, subscribe to audio and video, write YUV (raw video) and PCM (raw audio), merge with FFmpeg, and upload to storage.

At initialization, she follows the skill's advice to always use heap mode for raw data, since large frames can cause a stack overflow:

```cpp
init_params.rawdataOpts.videoRawDataMemoryMode = ZoomSDKRawDataMemoryModeHeap;
init_params.rawdataOpts.shareRawDataMemoryMode = ZoomSDKRawDataMemoryModeHeap;
init_params.rawdataOpts.audioRawDataMemoryMode = ZoomSDKRawDataMemoryModeHeap;
```

Once the status is `MEETING_STATUS_INMEETING`, she fetches the controller and checks permission before starting:

```cpp
auto* record_ctrl = meeting_service->GetMeetingRecordingController();
if (record_ctrl->CanStartRawRecording() == SDKERR_SUCCESS) {
    record_ctrl->StartRawRecording();
    GetAudioRawdataHelper()->subscribe(new MyAudioDelegate());
}
```

A video subscription belongs in the same branch. If the check returns anything else, the bot needs host or co-host status or a recording token.

Her callbacks run on SDK threads, so they do no heavy work. They pass data onward through a thread-safe queue, and a mutex protects state shared with the code that writes the files. She also keeps `CleanUPSDK()` out of every callback, as the skill warns.

For reference she reads Zoom's official Raw Recording Sample, zoom/meetingsdk-linux-raw-recording-sample, a traditional C++ project driven by config.txt. It demonstrates the full raw data workflow along with PulseAudio setup and multi-distro Docker support.